**Q: How do I find our SMS campaigns in Zoom Phone and attach or detach a phone number through the API?**

Four operations cover this in the Zoom Phone API reference of the partner-built Zoom plugin (anthropics/knowledge-work-plugins). List campaigns with `GET /phone/sms_campaigns`, operation ID `listAccountSMSCampaigns`, and read one with `GET /phone/sms_campaigns/{smsCampaignId}`, operation ID `GetSMSCampaign`. The API calls attaching and detaching "assign" and "unassign":

```
POST   /phone/sms_campaigns/{smsCampaignId}/phone_numbers
DELETE /phone/sms_campaigns/{smsCampaignId}/phone_numbers/{phoneNumberId}
```

The `POST` assigns a phone number to the campaign (`assignCampaignPhoneNumbers`). The `DELETE` unassigns a phone number (`unassignCampaignPhoneNumber`) and names that number in the path through `{phoneNumberId}`, which the assign path does not include.